**The coordinate space of Claude's image answers**

When the Claude API returns a bounding box, a click point or the location of a UI element, the numbers are pixel positions in the image Claude actually processed. That image is the one you submitted after any resize, and its origin is the top-left corner.

Whether a resize happens depends on the model's limits. An image inside the limits is left at its size, so returned coordinates line up with your file directly. A larger image is downscaled before Claude reads it, and its coordinates have to be converted back before they mean anything on the original.

Each model belongs to one of two tiers, and each tier sets two limits. One is a maximum long edge in pixels. The other is a maximum number of visual tokens, the unit in which an image's cost is counted.

| Tier | Models | Max long edge | Max visual tokens |
|---|---|---|---|
| High-resolution | Claude 4.7 and later models | 2576 px | 4784 |
| Standard | All other models | 1568 px | 1568 |

The visual-token cost of an image is `ceil(width / 28) * ceil(height / 28)`. A 700x560 image, for example, costs 25 * 20 = 500 tokens and fits either tier unchanged.

One more step follows the resize. On both tiers, Claude pads every image on the bottom and right edges up to a multiple of 28 pixels. Since nothing is added at the top or left, the origin stays where it was. Conversion code should therefore work with the resized size and never divide by the padded one, and there is no reason to add the padding yourself.